**A task in Claude Science, from request to finish**

This timeline follows the mechanisms that come into play during a task in Claude Science, Anthropic's agentic research app.

**Before anything runs.** The scientist's request becomes a step-by-step plan. Claude Science holds execution until that plan is approved.

**At the first request for access.** An agent that needs to open a folder, run code or reach a new website brings up an approval card with three choices: once, for this project, or always. Below the card is an OS-level sandbox with deny-by-default network egress. A human-approval broker stands in front of code execution, network grants, host file access, deletions, MCP tools, remote compute and skill persistence.

**When data loads.** The dataset enters a persistent kernel, in Python or R, a single time. Dataframes, variables and loaded models remain in memory from then until the analysis ends.

**While work is under way.** The approved plan stays visible as a checklist, and the scientist can still edit it or scope it down. Each figure the agent generates is fed back into its context, so it can QC its own output. Anthropic's example is an agent that notices the outlier cluster in its own UMAP and filters it before continuing. In the background, a separate reviewer agent reads the session's transcript for claims that it cannot trace to evidence.

**Before the agent finishes.** The reviewer's findings appear inline at the suspect sentence, and the agent fixes them.

**At any point.** The reviewer, which runs every session by default, can be triggered manually. Approval decisions are all reviewable and revocable from one permissions screen.